# Glossary: Five Thinking and Effort Terms for Claude API Java Developers

**Adaptive thinking.** A mode in which Claude settles dynamically whether to reason and for how long. It is recommended for Claude 4.6+ models (Fable / Mythos 5/5.1/5.2, Opus 4.6+, Sonnet 4.6+). The Java type is `ThinkingConfigAdaptive`, and `.thinking(...)` takes an instance as is, with no manual union wrapping.

**Default effort.** The level a model uses when the request names none. Claude Opus 5 defaults to `high`. Claude Opus 5.5, Claude Opus 5.6 and Claude Sonnet 5.6 default to `medium`.

**Display.** The setting that determines whether thinking text reaches the caller. Its default is omitted on Opus 4.7+, Sonnet 5+, Fable 5/5.1/5.2 and Mythos 5/5.1/5.2, which leaves the thinking text empty. A caller who wants to read it opts in:

```java
ThinkingConfigAdaptive.builder()
    .display(ThinkingConfigAdaptive.Display.SUMMARIZED)
    .build()
```

**Effort.** A request setting used for cost-quality control, with five levels: `LOW`, `MEDIUM`, `HIGH`, `XHIGH` and `MAX`. It lives inside `com.anthropic.models.messages.OutputConfig`. Searching `MessageCreateParams.Builder` for `.effort()` turns up nothing, because the value is nested one level down:

```java
.outputConfig(OutputConfig.builder()
    .effort(OutputConfig.Effort.HIGH)
    .build())
```

**Unwrap pair.** A boolean check and a matching accessor on `ContentBlock`, the type of each item in a response's content. One example is `isThinking()` with `asThinking()`. These pairs are an alternative to the accessors that return `Optional<T>`. The unwrap call throws if the block holds another variant, so it belongs after its check.